**Changing something through an MCP server**

Booking a room changes something, and only one of the three MCP features can do that. Resources can't, since they are data that can only be read. Prompts can't either, being nothing more than stored messages; a prompt may ask for a room to be booked, but Claude still has to call something that performs the booking. So whenever a developer wants Claude to carry out an action through an MCP server, the thing to add is a tool.